Token Weather is a Claude Code mod that shows context window usage as a weather forecast in the band above the prompt. It refreshes that band once per turn and does not update it while a turn is in progress. The mod takes its reading in the `turn.complete` hook, which follows each main-loop turn; subagent turns are skipped. The mod is shared in the anthropics/claude-code-playground repository.